Claude Cowork becomes more powerful when it works directly with the systems a person already uses, such as a lakehouse, a data warehouse, or Teams and email. The person decides on permissions and access. The feature that provides this direct link is called connectors, and the place to configure them is the Customize menu in Cowork, under Connectors (Customize → Connectors).